Suppose an agent's job involves a particular host, such as `api.example.com`, and its Claude Managed Agents cloud environment uses `"type": "limited"` networking. The developer permits that host by listing it in the body of `POST /v1/environments` (beta `managed-agents-2026-04-01`). The list goes in the `networking` object under `config`, where it sits alongside the package manager and MCP server flags, and its field name is `allowed_hosts`.

```json
{
  "name": "restricted-env",
  "config": {
    "type": "cloud",
    "networking": {
      "type": "limited",
      "allow_package_managers": true,
      "allow_mcp_servers": true,
      "allowed_hosts": ["api.example.com"]
    }
  }
}
```